**Q: I assumed the ASM JSON from Claude's Instrument Data to Allotrope skill was just a tidier file for reading on screen. Is there more to it?**

The aim is integration with other systems. Claude's Instrument Data to Allotrope skill converts raw instrument files into Allotrope Simple Model (ASM) JSON or a flattened 2D CSV so that the data is easier to bring into a LIMS (laboratory information management system), an ELN (electronic lab notebook) or a data lake. Both output types share that purpose. If your lab needs plate reader and cell counter results in its LIMS, for instance, the skill gives you a standardized version of each raw export to load, in place of two differently structured instrument files.